**Which dependency pins change for `anthropic` 1.x?**

*Upgrading the `anthropic` Python SDK, 0.x to 1.x. Which pins do I touch?*

Look for two sets of entries. The first is `anthropic` itself, wherever it appears in manifests and lockfiles such as `pyproject.toml`, `requirements*.txt`, `uv.lock` or `poetry.lock`. Rewrite it in the file's existing style, for example `anthropic>=1,<2`, and regenerate the lockfile with your project's own tool.

The second is `httpx-aiohttp`, which may also be spelled `httpx_aiohttp`, so search for both forms. If it was pinned only to make `DefaultAioHttpClient()` work, remove it: in 1.x the aiohttp transport ships inside the SDK, and the `aiohttp` extra installs only `aiohttp`.